**Typing the arguments of built-in Claude Code tools**

An application on the TypeScript Agent SDK that wants compile-time types for the input passed to built-in Claude Code tools can import them instead of writing its own. Shell calls use `BashInput`, file work uses `FileReadInput`, `FileWriteInput` and `FileEditInput`, searching uses `GlobInput` and `GrepInput`, and web access uses `WebFetchInput` and `WebSearchInput`. `AgentInput`, `AskUserQuestionInput`, `MonitorInput`, `NotebookEditInput` and `TodoWriteInput` are available too.

```typescript
import type { BashInput, FileEditInput } from "@anthropic-ai/claude-agent-sdk/sdk-tools";
```

All of these come from `@anthropic-ai/claude-agent-sdk/sdk-tools`, and the union that contains them, along with other tool input types, is named `ToolInputSchemas`.